A product manager at an insurance software company has to decide whether a sprint spent reworking document search is worth it. Her engineers say the right passage too often fails to appear in the results, and she wants a number before approving the work.

Anthropic published one for Contextual Embeddings, the technique of adding relevant context to each document chunk before embedding it in a Retrieval Augmented Generation (RAG) pipeline for Claude. The Claude Cookbook guide "Enhancing RAG with contextual retrieval," dated September 13, 2024, reported that Contextual Embeddings cut the top-20-chunk retrieval failure rate by 35%. That figure was an average over all the data sources Anthropic tested, so it describes those tests rather than her own documents. Her team can measure its corpus with the guide's Pass@k metric, which checks whether the correct chunk is among the first k retrieved.